**`Failed to get latest version`, `Failed to get manifest` and `Failed to download binary`**

`Failed to get latest version`, `Failed to get manifest` and `Failed to download binary` come from the Claude Code Windows install script. They mean the script stopped while getting the version number, the manifest or the binary, respectively, from `downloads.claude.ai`. Each message has a more specific error behind it. In PowerShell, read the text after the message's first colon. In CMD, read the `curl` line printed above the message.